`allowManagedHooksOnly`, `disableAllHooks`, and `disableSideloadFlags` are the Claude Code managed settings keys that block plugin hooks in Claude Desktop SSH remote sessions, and the place where a key is set matters. For a host where no hook from any part of a copied plugin may run, set the key to `true` on the host itself. A host-side key can't be counted on to stop the copying. Rely only on the device's settings to keep Claude Desktop from sending a plugin's `hooks` directory to the host.